A design agency runs an asset-library MCP server behind an MCP tunnel for Claude Enterprise, using Docker Compose. After a compromise, the engineer deleted the `data/` directory that held the credentials and wants to install the replacement tunnel from the same deployment directory.

Reuse works unless the old tunnel's banner said "This is a beta tunnel," in which case a new directory is needed. Once the Owner has created the new tunnel, and before installing, change `TUNNEL_ID` and `TUNNEL_DOMAIN` in `.env` to the new tunnel's ID and domain. Skip the setup's usual commands that prepare the deployment directory, and run this in your directory in their place:

```bash
sudo install -d -m 0700 -o 65532 -g 65532 data
```

Continue with the Docker Compose setup, using new tokens and a new certificate authority (CA).